# Troubleshooting: a Claude Code artifact won't publish

Artifacts are interactive web pages that Claude Code publishes from your session to claude.ai. The entries below cover ways a publish goes wrong.

**The publish fails for size.** The rendered page has a ceiling of 23 MiB. A page larger than 16 MiB also needs Claude Code v2.1.348 or later, so check your version if the page falls between those two figures. Look first at large embedded images, which are the usual cause.

**The publish fails on the page's content.** Claude publishes artifacts as HTML. A page that can't be decoded as text fails, and so does a page containing the replacement character `U+FFFD`.

**The file is refused without being read.** This happens when the file's path names a network host. A mapped-drive exception exists on Windows.

**Claude wrote a local HTML file, or said it can't publish.** Artifacts have six availability conditions: plan, authentication, model provider, organization policy, encryption keys, and surface. All of them must hold. If even one is unmet, Claude writes a local HTML file or tells you that it cannot publish.

**Artifacts are unavailable behind a proxy, VPN, or web filter.** Claude Code learns whether your organization allows artifacts from a policy that it loads from `api.anthropic.com`. While that policy can't be loaded, artifacts are unavailable, and Claude explains why when you ask for one. Ask whoever runs the proxy, VPN, or filter to let `api.anthropic.com` through. Claude Code continues to retry in the background, and artifacts become available after the policy loads and allows them.